The `file` block of the `anthropic_beta_skill` resource, in the Anthropic Terraform provider, declares one file of a Claude skill. All of a skill's files go in one top-level directory, and `SKILL.md` sits at the root of that directory. Every file has to be declared, because a new version contains only the files declared in the resource. Here both files share the `sql-style` directory:

```terraform
file {
  path    = "sql-style/SKILL.md"
  content = <<-EOT
    ---
    name: sql-style
    description: Write SQL that follows the team's house style.
    ---

    Lowercase keywords, one clause per line, CTEs over nested subqueries.
  EOT
}

file {
  path    = "sql-style/conventions.md"
  content = "- lowercase keywords\n- one clause per line\n- prefer CTEs\n"
}
```